To show growers which revision of the spray-log instructions is live, an orchard-management app makes two requests: one to learn the newest revision's long numeric stamp, another to fetch that revision by putting the number in the URL.

The current Skills API on Claude Platform, reached without the `skills-2025-10-02` beta header, does this in one request:

```
GET /v1/skills/{skill_id}/versions/latest
```

That call resolves the newest version of an Agent Skill directly. For a particular version, the URL now takes the version ID, which starts with `skver_`, in place of the epoch-microsecond string that the beta used. Wherever the app stored an epoch-microsecond value, it should store the version's `id` or use `latest`. IDs with the `skill_version_` prefix that were captured during the beta need no conversion, since the current API accepts them as input.